Scrolling through autocomplete on his client object, a Python developer at a print shop can't spot the method that starts a conversation with the proof-checking agent he configured earlier. He is looking one level too high. For Claude Managed Agents, which is in beta on the Claude API and Claude Platform on AWS, the Python SDK puts session creation under the `beta` namespace, at `client.beta.sessions.create`:

```python
session = client.beta.sessions.create(
    agent="agent_01J8XkN5uT3vHpLqRfWdY2",
    environment_id="env_01K2mPsT7hNwR4jXuLvCqD8",
    title="My first session",
)
```

The `agent` argument takes the agent ID and `environment_id` takes the environment ID. He copies both from the Claude Console in place of these example values. The `title` argument is the session's title, so he could write "Brochure proof check". Sessions are stateful resources, and their transcripts persist until he deletes them. Managed Agents requires the `managed-agents-2026-04-01` beta header.